Maia, the Claude-powered AI assistant from the data integration company Matillion, cut one customer's pipeline work sharply. Anthropic's Matillion case study reports that sophisticated data transformations which had taken that customer 40 hours took 1 hour with Maia. The case study presents the result as 40x faster pipeline creation. The figure describes a single customer's experience.